`rpc.sock` is the Unix socket through which Claude Desktop reaches its helper program on a remote machine during an SSH session. It lives under `~/.claude/remote/run/`, and Desktop gets to it through the user's SSH connection. The socket has mode 600 and its folder has mode 700, so on Linux or macOS no other user apart from root can connect to it. The helper listens on no network port, although Claude Code and the programs that it starts can.